**How do I run the tests for Claude Code Base Action locally?**

Claude Code Base Action has two kinds of tests, each with its own command. Unit tests run through Bun:

```bash
bun test
```

Integration tests exercise GitHub Actions on your own machine and run through a script:

```bash
./test-local.sh
```

That script runs the GitHub Action workflow locally using Docker. If `act` (from nektos/act) is not already present, the script installs it, and on macOS that installation requires Homebrew. The script also requires your `ANTHROPIC_API_KEY` environment variable to be set before you start it.